A screenwriting tool checks continuity across a long-running TV series by sending many episodes' scripts in one request. Its developer sized each bundle with token counts recorded on Claude Sonnet 4.6, and wants to know what fits on Claude Fable 5.

At their June 9, 2026 launch, Claude Fable 5 and Claude Mythos 5 each supported a 1M token context window by default, along with 128k max output tokens. The old counts need adjusting, though. Both models used the tokenizer introduced with Claude Opus 4.7; a tokenizer is what splits text into the tokens that those limits count. Compared with models before Claude Opus 4.7, identical text produced roughly 30% more tokens.

That 30% is an approximation. The exact increase depended on the content and workload shape, so dialogue-heavy scripts should be measured again before the developer decides how many episodes go in a bundle.